A volunteer for a neighborhood association hosts its Zoom meeting page on a static host and added the helper script that stands in for server headers, yet nothing changed. That script is `coi-serviceworker.js`, the service worker that the Zoom plugin's SharedArrayBuffer guide uses to enable SharedArrayBuffer where custom headers aren't allowed. It is loaded before any other scripts:

```html
<script src="coi-serviceworker.js"></script>
```

When this method doesn't work, the guide gives the cause as a service worker that is not registered or not at the root. The volunteer should make sure that `coi-serviceworker.js` sits in the root directory, confirm the registration under DevTools > Application > Service Workers, and try a hard refresh with Ctrl+Shift+R.